**Q: When Claude Code launched several fork subagents at once, I sometimes saw them trying to kick off each other's tasks. Did Anthropic do anything about that?**

It did, in Claude Code 2.1.307. For fork subagents (forks) that are launched together, each one is now told which launch is its own. With that information a fork can tell its own assignment apart from the ones given to the other forks.

According to the Claude Code changelog, the result is that "forks are much less likely to try to start each other's work". That wording describes a reduced likelihood and doesn't promise that the mix-up can never happen. The improvement concerns forks launched together, and it arrived with version 2.1.307.